**`limit`, `has_more`, `last_id`, and `after_id` for webhook endpoints**

`limit` sets how many organization webhook endpoints (Claude API, beta) a list request to the Admin API returns: up to 20 when you leave it out, and up to 100 when you set it. `has_more` in the response of `GET /v1/organizations/webhooks` is `true` when another page exists. To fetch that page, take `last_id` from the response and pass it as `after_id` in the next request.